After entering the IT desk's address as the place for Claude seat questions, a clinic network's operations manager waits for a verification message to arrive in that inbox. Nothing comes, and she wonders whether the save failed.

The silence is expected. She set an internal help contact, the person or team inside an organization whom members contact about access, seats, and features the organization manages, available on Claude Team and Enterprise plans. Claude sends no confirmation email when this contact is set, so the Primary Owner or Owner making the change should check the address before clicking "Save changes." If she spots a typo afterward, she can edit the Email field in the Internal help contact section and save again. As Primary Owner, she won't see the contact on her own account page, so another member can confirm what appears in Settings > Account.